Forced tool use means setting `tool_choice` so that the model has to call a tool, and Claude Fable 5.2 doesn't support it. In the Messages API, each of these values returns a 400 `invalid_request_error` on that model:

```json
{"type": "any"}
```

```json
{"type": "tool", "name": "..."}
```

`{"type": "auto"}` remains valid on Claude Fable 5.2 and is the setting to keep.